A hotel group's document browser picks icons and viewers by file extension. A manager added a Word handbook to a claude.ai project, and the browser, expecting an Office binary, tries to open plain text in its Word viewer.

The Claude Compliance API, available to Claude Enterprise organizations, reports what claude.ai stored. When claude.ai converts a document such as a Word file to text as it is added to a project, the attachment has `type` `project_doc`, not `project_file`. A `project_doc` is always `text/plain`, whatever the filename suggests. Even a Markdown name gets that type:

```json
{
  "id": "claude_proj_doc_01YnT8sBcWvUtXzQpMkRfDgH",
  "created_at": "2026-04-10T08:09:11Z",
  "filename": "requirements.md",
  "mime_type": "text/plain",
  "type": "project_doc"
}
```

The browser should choose a text viewer for these entries and read them with Get project document content instead of Download file content.